**Comparison: editing the agent versus overriding one session**

Two routes exist for giving a Claude Managed Agents workload an extra tool or a different model. They differ in how far the change reaches.

| | Update the agent | Override at session creation |
|---|---|---|
| Call | `POST /v1/agents/{id}` | Session `agent` set to `{"type": "agent_with_overrides", "id": ...}` |
| New agent version | Yes, when something changes | No |
| Reach | Later sessions that use the latest version | That session only |
| Suits | A lasting improvement | A trial or a one-off need |

The update route belongs to the agent endpoints: `POST /v1/agents` creates an agent, `GET /v1/agents` lists them, and `GET /v1/agents/{id}` reads one before it is updated with a `POST` to the same path.

The override route accepts `model`, `system`, `tools`, `mcp_servers` and `skills`. A field that is omitted comes from the referenced agent version, and a field given a value displaces the agent's value completely. No merging takes place: a `tools` override naming only the new tool yields a session with only that tool, so the list has to repeat every existing tool the session still needs.

The two routes interact through `version`. An override without `version` sits on the agent's latest version, the same default that applies to a string ID and to a `{"type": "agent"}` object. If a colleague updates the agent during a trial, later override sessions inherit the edited fields. Adding `version` to the `agent_with_overrides` object fixes the base that the overrides apply to.